Wrapping a Model Context Protocol (MCP) tool as a custom tool in Claude Managed Agents (beta) changes which permission default applies to it. The MCP toolset starts from `always_ask`, but a wrapped tool is declared as a `custom` tool and therefore starts from `always_allow`. For that reason, give every wrapped tool an explicit policy. The field to set is `PermissionPolicy` in C# and Go, `permissionPolicy` in Java and PHP, and `permission_policy` otherwise.